While tidying her team's Claude Code settings, a platform engineer finds two entries that look like duplicates: one file says `"deny": ["WebFetch"]` and another uses `WebFetch(domain:*)`. She plans to replace one with the other for consistency.

She should check the effect first, because the two rules aren't interchangeable. The first is a bare rule, the tool name with no `domain:` part. The second is a domain rule with a wildcard for every domain. Both cover every URL, but Claude Code applies them differently.

One difference concerns the sandbox, which keeps allowed and denied domain lists for sandboxed commands. Only the `domain:` form in settings also adds its domain to that allowed or denied list. A bare `WebFetch` rule, whether in `allow` or `deny`, doesn't change which hosts sandboxed commands can reach. Swapping the forms would therefore alter network access for those commands.